A staleness check at a commercial print shop warns when the repository-backed collection of Claude extensions has gone a day without refreshing. It has been silent all week, even though the refreshes have been failing.

The check compares the clock with `last_sync_ended_at` on the marketplace object in the Plugins API for Claude Enterprise. That field is when the most recent synchronization attempt finished, whatever its outcome, so failed attempts keep it recent. Reading `sync_status` alongside it tells the check whether the attempt ended in `success`.

Two other cases need handling. For a connected repository that has not synchronized yet, `last_sync_ended_at` holds the time the marketplace was created, so a timestamp alone does not prove that an attempt ran. For a marketplace that is not synchronized, the field is `null`. Both fields come from `GET /v1/organizations/plugin_marketplaces/{marketplace_id}` with the `read:plugins` scope.